A user's attempt to add a GitHub or git plugin marketplace in Claude Code can be refused even though the repository appears on the organization's allowlist. Naming the same `repo` or `url` isn't enough: the `ref` (branch, tag, or commit SHA) and the `path` (marketplace file location) must each equal the entry's value, or be absent from both. This is the exact matching rule of `strictKnownMarketplaces`. It governs every source type except `github` owner wildcards and the regex entries `hostPattern` and `pathPattern`.